**We reuse one web fetch definition across requests, but some requests leave out a tool that its `url_sources` filter mentions. Does the Claude API just skip the unknown name?**

No, the request fails with an error. `url_sources` limits where the web fetch tool may pick up URLs, and its filters list tools as `tool_reference` objects. Every name listed has to match a tool in that request's `tools` array. The kind of tool matters too. A filter under `client_tool_results` must name client tools, and a filter under `server_tool_results` must name a server tool, meaning `web_search` or `web_fetch`. When a request drops a tool, remove its `tool_reference` from the filter as well. For example, `{"type": "tool_reference", "name": "run_code"}` is valid only when `run_code` is defined in the same request.